**Q: I ran my eval at several Claude effort levels and the score barely moved while cost climbed. How should I read that?**

That sweep is the measurement Anthropic recommends for understanding the cost-performance tradeoff of a particular application. Effort tells Claude how hard to work, and running your evaluation across its levels shows what extra work buys on your task. Check one condition first: whether the evaluation is saturated. According to Anthropic's article on reducing cost with Claude Platform, a flat performance-cost curve across effort levels on a non-saturated evaluation suggests the task is not bound by thinking compute. In that situation, increasing effort is not beneficial.